**Since `marketplace.json` lives inside `.claude-plugin/`, I figured my plugin's `source` needs to climb out with `../plugins/...`. Is that how Claude Code resolves it?**

No. Claude Code resolves a plugin entry's relative `source` from the marketplace root, not from the folder holding the JSON file. The root is the directory that contains `.claude-plugin/`, so there's nothing to climb out of.

With a marketplace at `my-marketplace/` and a plugin at `my-marketplace/plugins/my-first-plugin`, the entry reads:

```json
{
  "name": "my-first-plugin",
  "source": "./plugins/my-first-plugin"
}
```

Leave `..` out entirely. `claude plugin validate` flags an entry whose path contains `..` as invalid, with a message beginning `Path contains "..": ./../plugins/my-first-plugin`.